**`BetaNavigationRefused` in Claude's context**

`BetaNavigationRefused` records a navigation that a browser driver's request hook blocked, in the beta browser toolset of the Python and TypeScript SDKs. However many of these entries a state report contains, the SDK shows Claude one line of text for all of them, and that line has no URL. Since a refused navigation isn't an API state change, the line sits outside the `browser_state` block, which the SDK builds from the report.